# A smoke-test suite to run before each deployment

The checks below catch configuration errors specific to Claude Models on Google Cloud (Anthropic managed). Each names an action, the expected result and the response to a failure.

**Test A: user profiles round trip.** Create, retrieve, list and update a profile. Skip delete, which the docs do not list for this platform. On failure, inspect the client version: Python below 2.3.0, Java below 3.3.0, PHP below 1.3.0, TypeScript `@anthropic-ai/google-cloud-sdk` below 1.1.1 and C# `Anthropic.GoogleCloud` below 1.0.1 address the workspace URL. The latest client or the organization-level base URL resolves it.

**Test B: computer use tool version.** For Claude Opus 5.6 and Claude Sonnet 5.6, assert that the configuration holds `computer_toolset_20260801`, since `computer_20251124` is rejected by both. The platform supports computer use, but its full set of accepted versions is unconfirmed, so send a live request for each pairing in use.

**Test C: fast mode guard.** Fail the build when `speed: "fast"` is paired with Claude Opus 4.6, which returns a 400 here, or with Claude Opus 5, whose fast mode is limited to the Claude API (Messages and Managed Agents). In Messages requests, allow Claude Opus 5.5, Claude Fable 5.2 and Claude Mythos 5.2. Flag other models as unconfirmed.

**Test D: fallbacks.** Send this beta field to Claude Sonnet 5.5:

```json
{ "fallbacks": "default" }
```

The `"default"` form uses the beta `server-side-fallback-2026-07-01`. If the API rejects `fallbacks`, drop the field and switch the client to the SDK's `BetaRefusalFallbackMiddleware`.